**What "Possible 400 error" means for billing and answers**

The label "Possible 400 error" applies to Claude Fable 5.1, Claude Opus 5.5, Claude Sonnet 5.5, and Claude Haiku 5.5 when the beta setting `prefix_mismatch_behavior` is unset. A request whose thinking blocks fail the prefix check, because content before them changed, is either rejected or accepted. If accepted, the failing blocks reach the model like any other input and are billed. Claude then works from reasoning about content that is no longer the same. Write code that handles both the error and the no-error case.